# Decision guide: which ID groups your Claude Managed Agents spans?

The trace ID is not enough to gather the OpenTelemetry spans of a Claude Managed Agents session, because one session's spans can be spread over several traces. Two string attributes serve as grouping keys for a session view such as a transcript.

**You want everything about one session.** Group by `anthropic.session.id`, which holds the session ID. A call such as `anthropic.sessions.list` acts on no single session, so its spans, and those of similar methods, lack the attribute.

**You want one thread inside the session.** Group by `gen_ai.conversation.id`. Unless you override it, its value identifies the session thread that owns the span. It is missing in two cases:

- Anthropic SDK spans that have no thread, when the conversation ID option isn't set.
- API spans for Sessions API requests other than requests to one thread.

**You already have a conversation ID in your application.** Set the SDK's conversation ID option. Your value takes the place of the thread ID in `gen_ai.conversation.id`, and SDK spans with no thread then have the attribute too. The option's name depends on the language:

| SDK language | Option |
| --- | --- |
| TypeScript, Java, PHP | `conversationId` |
| C# | `ConversationId` |
| Go | `option.WithOpenTelemetryConversationID()` |
| Other SDKs | `conversation_id` |

The option replaces the thread ID and doesn't add a second value. If a query relies on finding thread IDs in `gen_ai.conversation.id`, review it before you set the option.